# Why a request fails when you pass --profile to the ant CLI

**Situation.** A token from an interactive `ant auth login` sign-in is scoped to one workspace at most, so a developer who works in two workspaces keeps a named profile for each. A profile is the named slot under which `ant` stores a sign-in. The developer runs a one-off command against the second workspace, leaving the active profile untouched for later commands:

```bash
ant --profile other-ws models list
```

The request fails, although `ANTHROPIC_API_KEY` holds a working key in the same shell.

**Why the key doesn't help.** In the latest version of `ant`, and provided no key or token is piped to the command, `--profile` makes API requests disregard both `ANTHROPIC_API_KEY` and `ANTHROPIC_AUTH_TOKEN`. Any `Authorization` or `X-Api-Key` line in `ANTHROPIC_CUSTOM_HEADERS` is dropped as well.

**Two causes to check, under those same conditions:**

- *The profile is signed out.* Requests fail when `--profile` names a signed-out profile that holds no federation settings.
- *The profile doesn't exist.* A mistyped name, or a profile that was never created, makes requests fail when `--profile` names it.

**Fix.** Compare the name with the output of `ant profile list`, then sign in under the profile with `ant auth login --profile other-ws`, which creates it if it is missing. On a profile's first sign-in you choose the workspace in the browser, or pass `--workspace-id` to skip the picker.

**A misleading comparison.** The other one-command form, `ANTHROPIC_PROFILE=other-ws ant models list`, may succeed in that shell. When `ANTHROPIC_PROFILE` names a nonexistent profile, requests fail unless `ANTHROPIC_API_KEY` or `ANTHROPIC_AUTH_TOKEN` is set, so the success can come from the key.